**Questions and answers: edits, formatting and access in Claude for Google Workspace**

Claude for Google Workspace is Anthropic's add-on, in beta, for using Claude in Google Docs, Sheets and Slides.

*Can I check Claude's work before I accept it?*
Yes. You see suggested edits in Docs, highlighted cells in Sheets and new slides in Slides before accepting them, and you can accept or edit any change.

*What does that look like in a document?*
Claude for Google Docs can write a draft from scratch or tighten the wording and structure of text that you already have. You review the result as a suggestion, then apply it or dismiss it.

*Will my formatting survive?*
Anthropic says that it will. By its description, Claude follows your heading styles, builds from your deck's theme and leaves the formatting around a change intact.

*What can Claude read?*
It can read the file you open it in, and that includes any text, cells or slides you have selected. It can also read the connectors that your organization has enabled. Connectors bring context from other tools into the sidebar.

*Can it reach files that I cannot open?*
No. Its access matches your existing Google sharing permissions, so it only reaches what you already can.

*Is it limited to the open file?*
Not for spreadsheets. With Google's Sheets permission, Claude can also read, change and delete any spreadsheet that you are able to open.